**I've been poking around the Claude app on my iPhone and can't find a "sign out everywhere" button. Where is it hiding?**

It isn't in the mobile app. The option to sign out of your Claude account across all devices is not currently available in the Claude apps for iOS or Android. You need the web version of Claude: open a browser, sign in, and go to Settings > Account, which lives at claude.ai/settings/account. The "Log Out" button there ends every active session. Mobile devices are among the places that get signed out, so your iPhone will be logged out too, even though you trigger the action from the web.